# Rollout plan: giving each Linked billing customer their own token

A team wants its agent sandboxes to call Claude with per-customer OAuth access tokens, so that a bug in one sandbox can bill only that customer. The feature belongs to Linked billing in Claude Platform OAuth, a Beta Service whose behavior can change. The team's TypeScript back end adopts Anthropic's full refresh sample in four phases.

**Phase 1: find eligible customers.** Anyone who approved only the deprecated scope is excluded, because that customer has no access token of their own.

**Phase 2: keep what the sample provides.** It locks each customer from the read of the stored tokens until the new ones are stored. It sets `onHold` on the stored tokens before the refresh token leaves the process, so that a crash can't cause a second send. When only the secret-store write fails, it repeats the write and never the refresh.

**Phase 3: add what the sample lacks.**

| Item | Reason |
| --- | --- |
| `loadTokens()` and `saveTokens()` | They must fit the team's own secret store |
| A lock shared by all replicas | The built-in lock doesn't reach other replicas |
| Wait and resend after a `429` or `503` refusal | The sample only reports these as errors |
| A pause on other customers' refreshes after a lost refresh | It has to take effect on every replica |

**Phase 4: set the cadence.** `refreshConnection()` renews an access token once fewer than 10 minutes remain. The team runs it for each customer every 5 minutes, because any interval must be shorter than 10 minutes to always land inside that margin.